**Worked example: diagnosing stalled async calls in the Anthropic Java SDK**

A team streams responses from the Claude API and also makes ordinary async calls. To limit threads, they created one pool of four threads and passed it to both `completionExecutor` and `streamHandlerExecutor`. With four streams open, their ordinary calls were delayed.

**Who does what.** The completion executor, one per client, launches async requests, processes the responses and runs `thenApply`-style callbacks when a call completes. Handlers for async streams go to the `streamHandlerExecutor`.

**Why calls stalled.** An async stream keeps its `streamHandlerExecutor` thread for as long as the stream lasts. Four streams took all four threads, leaving none for the completion work. A bounded executor must not serve both roles.

**A change that misses the cause.** One developer swapped `thenApply` for `thenApplyAsync`. Methods with the `Async` suffix do bypass the completion executor, as does a callback added to an already completed future, which runs on the adding thread. Starting requests and processing responses still needed the occupied pool, however.

**The fix.** They stopped sharing the pool. While testing, they needed a variant with another base URL and retry count, and derived it without new pools:

```java
AnthropicClient clientWithOptions = client.withOptions(optionsBuilder -> {
    optionsBuilder.baseUrl("https://example.com");
    optionsBuilder.maxRetries(42);
});
```

`withOptions()` reuses the existing connection and thread pools and leaves `client` unchanged.

**A last failure.** Their test closed the client right after sending a request, and the call failed with `RejectedExecutionException`. Async calls need to finish before the client closes, so the test now waits first, where `params` is its `MessageCreateParams` request:

```java
CompletableFuture<Message> message = client.async().messages().create(params);
message.join();
```